**Q: If the QuickDesign skill barely wants Claude to use Seedance i2v, why does it bother documenting the model at all?**

The card is there for recognition of the exceptions. In the QuickDesign skill, `seedance-2.0-r2v` (Seedance 2.0 reference-to-video, or R2V) is the universal default for everything UGC. The separate card for `seedance-2.0-i2v`, the image-to-video variant, exists so that the agent can recognize the rare occasions when i2v really is the right call and can document why it chose it. The skill still expects its defaults to come from R2V, so having an i2v card does not make i2v a routine option.